**A strict schema rejects extra fields**

A developer of a crossword-publishing tool validates every response against a schema that allows only `data` and `next_page` in a file list. Calls from the agent service fail validation because three unexpected fields show up.

Those calls carry `anthropic-beta: managed-agents-2026-04-01` and not `files-api-2025-04-14`. In that case Claude Platform's Files API returns its stable shapes, with a compatibility addition on `GET /v1/files`: the list response includes `has_more`, `first_id` and `last_id` alongside `next_page`.

| Request | List fields |
| --- | --- |
| `managed-agents-2026-04-01` | `data`, `next_page`, `has_more`, `first_id`, `last_id` |
| Later Managed Agents beta versions | `data`, `next_page` |

The schema should accept the three older fields as optional. Making them required would break the tool on a later Managed Agents beta version, which receives the plain shape. Paging logic should rely on `next_page`, which is part of both shapes.